Marta, a game studio developer, has a folder of skills inside the sandbox that her agent's sessions use. Her drafts point to it as `skills/art`, as `/opt/app/../skills` and as `/mnt/memory/skills`, and none of the three is valid.

In Claude Managed Agents on Amazon Bedrock (beta), such a folder is declared as a `sandbox_path` entry in the `skills` array of `POST /anthropic/v1/agents`. Its `path` must be absolute, which rules out the first draft. It cannot contain a ".." segment, which rules out the second. It cannot be `/mnt/memory` or anything under it, because sessions write there, so the third fails too.

```json
"skills": [{"type": "sandbox_path", "path": "/opt/skills/art"}]
```

The path holds up to 1024 printable ASCII characters and allows no template variable. The session's agent must also have the `read` tool enabled.